**Q: I'm typing an enum for plugin install preferences in our Claude API client. Which values does it need?**

The type you want in the Claude platform's beta organization Plugins API is `BetaPluginInstallationPreference`, and it has four possible values: `"auto_install"`, `"available"`, `"not_available"` and `"required"`. The reference defines it this way:

```
BetaPluginInstallationPreference = "auto_install" or "available" or "not_available" or "required"
```

All four are lowercase strings, and the two multi-word values use an underscore. An enum that lists those four covers the type as the beta API defines it.